Drone photos are large, so a roof-inspection assistant sends each one to Claude at full size, then swaps in a thumbnail a few turns later. It also truncates old weather reports returned by its tools. Soon after each swap, Claude API requests can fail with a 400 error.

The cause is preserved thinking. On models that have it, Claude's reasoning depends on the content that came before it. When application code clears, shortens, or re-encodes something it already sent, the thinking after that point becomes invalid and the request fails the prefix check.

Size decisions therefore happen up front. Downscale each image and shorten each tool result before sending it the first time, then resend that exact version.

For clearing old tool results later, along with images inside them, use context editing: `context_management` with an edit of type `clear_tool_uses_20250919` and the beta header `context-management-2025-06-27`.